The head of communications at a museum is nervous about letting staff work on visitor messaging through an AI chat. Her fear is specific: a loosely worded request might blast a half-finished announcement to every subscriber, or let an intern do more than the intern's account allows.

The listing for Pushwoosh ManyMoney, a Claude marketplace plugin that connects an AI client to a Pushwoosh project, addresses both worries. It states that every action runs under the user's own Pushwoosh permissions. It also says: "To prevent accidental broadcasts, sending live messages is intentionally not exposed." Her staff could use the plugin to create segments, draft presets and build Customer Journeys, while the sending of live messages is deliberately left out of what the plugin offers.